**Why Cowork's cache lifetime split can read zero**

A Cowork `api_request` event, part of OpenTelemetry monitoring on Team and Enterprise plans, can show `cache_creation_tokens` above zero while both of its per-lifetime portions read `0`. This happens when the API response doesn't report how cache writes divide between the 5-minute and 1-hour lifetimes. Where requests pass through an LLM gateway, the thing to check is whether each response's `usage` contains the `cache_creation` object. The affected attributes are `cache_creation_5m_tokens` for the 5-minute portion and `cache_creation_1h_tokens` for the 1-hour portion, sent by Claude Desktop from version 3.1623.0.